**Handsontable Skills in the Claude marketplace**

Handsontable Skills is a plugin listed in the Claude marketplace. It provides Claude skills for two pieces of software. The first is Handsontable DataGrid, a JavaScript data grid component. The second is HyperFormula, a headless spreadsheet calculation engine. The listing sums up the plugin in one line: "Claude skills for Handsontable DataGrid (JavaScript data grid component) and HyperFormula (headless spreadsheet calculation engine)".

*Contents.* Two skills come with the plugin, one for each product. They are named `handsontable` and `hyperformula`, both written in lowercase. The `handsontable` skill goes with the data grid, and the `hyperformula` skill goes with the calculation engine. Each skill carries its own description saying when it should be used.

*Categories.* The marketplace files Handsontable Skills under two categories, Code and Databases.

*Developer tier.* A marketplace listing shows a developer tier, and for Handsontable Skills that tier is Verified. The marketplace explains the label this way: "Verified plugins come from developers whose identity Anthropic has verified." As worded, the label concerns who the developer is. In the case of Handsontable Skills, it means that Anthropic has verified the identity of the developer behind the plugin.

*Adding the plugin.* The listing for Handsontable Skills on claude.com has an "Add to Claude" link, which opens in a new tab.